**I assumed you can't resume a Code Mode session somewhere Code Mode is turned off. But mine just resumed fine. What's the catch?**

Your assumption matched the earlier behavior, when such a resume was refused. Claude Code 2.1.339 (December 7, 2026) changed it: resuming a Code Mode session where Code Mode is off usually moves the session to the ordinary tools. The catch is that the move is for good, so the session stays on the ordinary tools afterward. If you want a session to remain a Code Mode session, resume it only where Code Mode is on. Note the word "usually" as well: the move isn't promised in every case.